Food-truck owners get prep lists from an assistant that is moving from `claude-sonnet-5-5` to `claude-sonnet-5-6`. Its planning helper has been `claude-sonnet-5-5`, and the developer needs a helper that works on both sides of the rollout.

The helper is the advisor in the Claude API advisor tool (beta `advisor-tool-2026-03-01`), and the request's `model` is the executor. Both Sonnet executors accept ten advisors: the Mythos and Fable models (5.2, 5.1 and 5), `claude-opus-5-6`, `claude-opus-5-5`, `claude-opus-5` and `claude-sonnet-5-6`. Only the `claude-sonnet-5-5` executor also accepts `claude-sonnet-5-5`, so the current helper becomes invalid after the move.

Older models are no way out: a `claude-sonnet-5-5` executor returns a 400 for Claude Opus 4.8, Opus 4.7, Opus 4.6, Sonnet 5 and Sonnet 4.6 advisors. One definition from the shared list serves both executors:

```json
{"type": "advisor_20260301", "name": "advisor", "model": "claude-opus-5-5"}
```

The `claude-opus-5-6` advisor additionally requires data retention.